`client.beta.deployments.update` in the Python SDK changes an existing Claude Managed Agents (beta) scheduled deployment, and its `budget` argument sets a spending cap for each run. The object has `type` set to `"limit"` and a `max_list_cost` with an `amount` and a `currency`. The amount is a string in cents, so `"2000"` means $20. The returned deployment exposes the value at `budget.max_list_cost.amount`.

```python
updated_deployment = client.beta.deployments.update(
    deployment.id,
    budget={
        "type": "limit",
        "max_list_cost": {"amount": "2000", "currency": "USD"},
    },
)
print(updated_deployment.budget.max_list_cost.amount)  # 2000
```